**`anthropic[aiohttp]` installs a single extra package in 1.x**

`anthropic[aiohttp]` adds only `aiohttp` in version 1.x of the `anthropic` Python SDK. The aiohttp transport behind `DefaultAioHttpClient()` now ships inside the SDK, which makes the separate `httpx-aiohttp` package unnecessary for that client. Before deleting an `httpx-aiohttp` pin, confirm why it is there: removal is right when it existed solely to make `DefaultAioHttpClient()` work.

```python
from anthropic import DefaultAioHttpClient

http_client = DefaultAioHttpClient()  # no httpx-aiohttp needed on 1.x
```